**If I get captions through VideoDB in Claude, they're part of the picture itself, correct?**

Correct. The VideoDB connector for Claude adds burned-in subtitles, meaning the caption text is rendered into the video image. Subtitles are one of three related things it does with speech. It transcribes speech into timestamped text, so the words are tied to points in the video. It retrieves transcripts. And it adds the burned-in subtitles. The connector's Claude marketplace listing groups these under the heading "Transcribe and add captions."